Just after registering his company's custom gateway, administrator Yusuf finds two tokens in its log that no teammate's session explains. One was refused and one was let through.

They probably came from the gateway verification test that runs while an admin registers a custom-gateway audience. The Compliance API confirms it: on `ccr_agent_proxy_anthropic_oidc_token_minted` activities from `GET /v1/compliance/activities`, which record identity tokens minted by the Claude Code agent proxy, the `test_mint` field marks tokens from that test. The value "wrong_subject" is the probe token that the gateway must reject, and "right_subject" is the control token that it must accept. The field is empty for tokens minted for live sessions.

To leave test tokens out of a usage view, Yusuf filters in Python:

```python
live = [e for e in minted_events if not e["test_mint"]]
```